# Side by side: waiting with `wait` and waiting by ending the turn

After a slow tool reports that it is running, Claude's next response may call the `wait` tool or end the turn. A loop for async tools on the Claude Messages API has to cope with both. The comparison below follows Anthropic's Python tutorial, which uses `claude-opus-5-6`.

Both runs start alike. `messages` holds the `user` request "Run the tests of the api package and tell me what failed.", then an `assistant` message with the `run_tests` call, then a `user` message whose content is a list with one running `tool_result`.

## Run A: the response calls only `wait`

The tests are running and no other tool was called, so the loop holds the call: it gives no answer until the tests finish or the time limit passes. One `user` message then carries both the answer to `wait` and the late result, which is the final outcome of the tests.

## Run B: the response has text and no `tool_use` block

There is no call to answer. The loop stores the response first and then waits:

```python
add_response(response.content)
late_results = take_finished(MAX_IDLE_SECONDS)
if not late_results:
    return
add_results(late_results)
continue
```

When the tests finish in time, their result is stored and the next request goes out. An empty list ends the loop.

## Where the results land

In both runs, a response from Claude, appended as `{"role": "assistant", "content": content}`, stands between the running result and the late result. The late result therefore gets a `user` message of its own. Without such a response, the loop would add it to the earlier results message, where it would overwrite the running result of the same call.